Standard input/output is the communication channel used in the most common Model Context Protocol (MCP) setup. In that arrangement, the MCP client (the application's access point to tools) and the MCP server (the provider of those tools) run on the same machine and exchange messages through it. It is the usual choice but not the only one, because MCP also works over network protocols such as HTTP and WebSockets.